**Q: I'm new to this. I need to sort text into categories, but our rules are complicated and we only have a small set of labeled examples. Does Anthropic have a tutorial for that kind of problem?**

Yes. Anthropic's claude-cookbooks repository on GitHub includes a guide called "Classification with Claude", located in `capabilities/classification/`. It teaches how to use Claude for classification tasks, meaning tasks that assign an input to a category, and it is aimed especially at scenarios with complex business rules and limited training data. Those two conditions match what you describe.

According to the README of the repository's Capabilities section, the guide walks through data preparation, prompt engineering with retrieval-augmented generation (RAG), testing and evaluation. The main tutorial notebook is `capabilities/classification/guide.ipynb`.